**We accepted long answers as the price of using Claude. Was that wrong?** *Our museum guide app runs on Claude Opus 5.6. Visitors like the tone, but some screens hold only a few lines.*

You have more control than that. Current Claude models, Claude Opus 5.6 among them, give engaging responses, which suits applications built around rich, human-like interaction, and a museum guide is one of those. Where you need something shorter, the tool is prompt engineering, meaning that you write the prompt so it steers the model toward the result you want. For the small screens, use the prompt to guide Claude Opus 5.6 toward the length that fits, and leave the fuller style in place where there is room for it.